On Friday, a research assistant had Claude clean a survey export in a Slack thread, and Claude reported writing a tidy CSV. On Monday she replies asking for that file. The conversation is all there, but the CSV is gone.

Claude Tag gives each Slack thread a temporary sandbox, releases it when the thread goes quiet, and builds a fresh one on the next reply. Across that rebuild, the thread and its visible work persist, along with anything pushed to a branch, opened as a pull request, or posted into Slack. Files that existed only inside the sandbox do not persist, and her CSV was one of them.

To keep generated files, she should ask Claude to push them to a branch or post them in the thread, for example: "Post the cleaned CSV here when you finish."